# Design note: the internal proxy pattern with MCPB

An MCP Bundle (MCPB) is a local MCP server packaged as a `.mcpb` file, which Claude Desktop installs as a desktop extension. This note explains why the format is used for systems that stay inside an organization.

## Common uses

Organizations commonly build an MCPB to act as a secure proxy in front of internal MCP servers. They also build them to provide access to internal documentation, and to connect development tools while leaving their security architecture intact.

## Network position

The alternative design is a remote connector hosted on the developer's servers. MCPB is preferred over it when the target sits behind the firewall, as an issue tracker, an internal wiki, or a private database may. It is also preferred when zero-trust compliance inside corporate network boundaries is required, or when privacy-sensitive operations should not leave the user's machine.

## Identity and administration

MCPB is the option for authenticating through existing SSO (single sign-on) and browser sessions, which involves no token management. It is likewise the option when an organization wants full control over authentication, authorization, and audit logs. Organization-level admin controls, such as custom uploads and allowlists, also point to MCPB.

## Implementation language

The strong recommendation is to write the server in Node.js, for three reasons. Employees do not have to install a runtime, because Node.js is included with Claude Desktop on macOS and Windows. Its compatibility and reliability with Claude Desktop are the best among the language choices. MCP SDK support for it is extensive.